**Decision guide: which optional email settings does your self-hosted Claude Managed Agents server need?**

Email for risk detection alerts always needs a host, a sender and recipients. The other four settings depend on your answers to three questions.

**Does the SMTP server require sign-in?**
If it does, set `mail.username` (`CMA_MAIL__USERNAME`) to the sign-in name and give it a password through `mail.password` (`CMA_MAIL__PASSWORD`). If it doesn't, leave both out. There is no working middle option: a username without a password, or a password without a username, leaves the server unable to send email. The username has no default.

**Does the SMTP server listen on port 587?**
If so, skip `mail.port` (`CMA_MAIL__PORT`), because `587` is what the server uses when the setting is absent. Set it only when your SMTP server offers STARTTLS on a different port.

**Should readers be able to go from an alert to the console?**
Then set `console.url` (`CMA_CONSOLE__URL`) to the address where people open the console on your server. Alerts link to that address. Leave it unset, and they arrive with no link, since there is no default.

**Where do the chosen values go?**
For Docker Compose and Kubernetes deployments, the settings file holds the username, the port and the console address, along with the required values. Only the password stays outside it. On Docker Compose, it goes in `.env` in single quotes:

```text
CMA_MAIL__PASSWORD='your-password'
```